**`outputSchema` and `structuredContent` in mcp-builder**

`outputSchema` and `structuredContent` are the two names that Anthropic's mcp-builder skill (in the anthropics/skills GitHub repository) gives for handling the output of MCP (Model Context Protocol) tools. The skill advises defining `outputSchema` where possible for structured data. It also advises using `structuredContent` in tool responses, and it notes that this is a TypeScript SDK feature. The stated reason is that these help clients understand and process tool outputs.